A short name like `mailrelay` may be what a team calls its SMTP server, but a self-hosted Claude Managed Agents server running on Docker Compose needs the full hostname, for example `mailrelay.example.com`. This is the server that delivers risk detection alerts. Write the complete name, without a port, in the `mail.host` setting:

```yaml
mail:
  host: mailrelay.example.com
  from: cma-server@example.com
  recipients:
    - alerts@example.com
```